**Filling the wait while Claude Opus 5.6 reasons**

A streaming chat interface moved from Claude Opus 5.5 may have no summary text to show while Claude Opus 5.6 is reasoning. The client needs some sign of progress for that stretch, plus protection against timeouts. The gap exists because Claude Opus 5.6 returns each thinking summary after the reasoning finishes, whereas Claude Opus 5.5 streams it along the way. Everything else in the response still streams. The setting affected is `display: "summarized"`.